# Deltas or the accumulated message: what each one is for

Streaming from the Claude API with the Anthropic PHP SDK gives a program two views of the same response. One is the sequence of deltas, the fragments of content that arrive inside events. The other is the complete message assembled from those events. They serve different purposes.

**Deltas suit display.** For text that should appear on screen as it is generated, filter the events and echo each fragment. The two classes shown apply to streams from `$client->messages`.

```php
use Anthropic\Messages\RawContentBlockDeltaEvent;
use Anthropic\Messages\TextDelta;

foreach ($stream as $event) {
    if ($event instanceof RawContentBlockDeltaEvent && $event->delta instanceof TextDelta) {
        echo $event->delta->text;
    }
}
```

**The accumulated message suits program logic.** Joining fragments by hand is the wrong way to rebuild the response. `MessageAccumulator`, in the `Anthropic\Lib\Streaming` namespace, does that job, and its result includes the parsed tool input, the stop reason and the usage.

| Need | Where to get it |
|---|---|
| Text shown live | `$event->delta->text` on a `TextDelta` |
| Output token count | `$message->usage->outputTokens` on the accumulated message |
| Stop reason | The accumulated message |
| Input for running a tool | The accumulated message, after validation |

The last row has a condition attached. A request can pass `tools: $tools` to `createStream`, and the accumulator then parses the streamed input of a tool call. If that input is not valid JSON, it comes back empty. A weather tool that expects a city name, for instance, should confirm that the city is present before it runs.